**The `function_name_schema` naming pattern**

`function_name_schema` is a naming pattern for variables that hold Claude tool schemas, the JSON definitions that describe functions Claude can call. The variable takes the function's name followed by `_schema`. Using a consistent pattern like this keeps the code organized. In Python, the schema for the `get_current_datetime` function is named `get_current_datetime_schema`:

```python
get_current_datetime_schema = {
    "name": "get_current_datetime",
    # description and input_schema follow
}
```